Anthropic's status page shows platform status for Claude and is always available. During an outage, a user can check it to see the state of the platform. It is separate from the prioritized options for business-critical outages in the support messenger, which are offered to organization owners and admins on qualifying Enterprise plans.